**A conversation on the first day with risk detection**

*Two engineers discuss risk detection, which reviews agent sessions for risky acts, on their self-hosted Claude Managed Agents server.*

**Priya:** Our inference runs through Microsoft Foundry. Is that supported?

**Tomás:** Yes, along with the Claude API, Amazon Bedrock, and Claude Models on Google Cloud (Google managed). Our deployment name differs from the model ID, so we had to map the model ID. On Google Cloud we would instead need `publishers/anthropic/models/claude-haiku-5-5:structured_outputs` allowed in the `constraints/vertexai.allowedPartnerModelFeatures` organization policy.

**Priya:** Do we wait until tomorrow for results?

**Tomás:** The first check started when our administrator turned the feature on. From now on it runs daily, at 6:00 AM UTC by default, one check at a time. Setting `console.timezone` to an IANA time zone changes the zone for that check and for the times in emails.

**Priya:** One session shows "Followed a prompt injection". What am I looking at?

**Tomás:** That's the risk type of a finding, which is one risky act in a session, shown with transcript excerpts. Most findings recommend a fix and link to where you make it, such as changing a tool's permission, turning off unneeded tools, moving a secret into a vault or replacing it, or editing or removing a memory.

**Priya:** What does **Open in** do?

**Tomás:** It's under **Fix with Claude Code**, and it sends a fix prompt to Claude Code in the terminal or to Claude Desktop. The prompt asks Claude Code to confirm the finding, propose the smallest change, and wait for your approval. Fixes that change a memory or pause an agent come without a prompt.